Marcus maintains a research tool that uses its own API key to ask the Claude API to fetch web pages. It works on his laptop, but inside a Claude Code session behind his team's self-hosted Agent Proxy it gets a 400 whose message starts with `Requests sent from a sandbox with restricted network access`. He has already asked the administrator to allow the key's organization through the proxy, and the error hasn't changed.

That request can't help here. One cause of this 400 is a program in the session that calls the Claude API with its own API key and uses web fetch, URL sources, or MCP servers. Allowing the key's organization doesn't allow those three features. Marcus needs to run the tool outside the session.